`claude plugin eval` is a Claude Code command that arrived in version 2.1.269, released on September 11, 2026. It was added to run a plugin's eval suite, meaning its set of evaluations, against Claude Code. The release described the results as scored and reproducible, delivered as JSON along with an HTML report. The command's usage is available from its help flag:

```bash
claude plugin eval --help
```